`mcpServers` is the top-level object in an MCP config file for the Claude Code Base Action (`anthropics/claude-code-base-action`), the file passed with `--mcp-config` in `claude_args`. Its keys are server names. Under each name, the format given in the action's README has three fields: a `command`, an `args` array and an `env` object.

```json
{
  "mcpServers": {
    "server-name": {
      "command": "node",
      "args": ["./server.js"],
      "env": {
        "API_KEY": "your-api-key"
      }
    }
  }
}
```